No fixed time limit is supplied for an investigator to tell the Institutional Review Board and the Data Coordinating Center/study sponsor about an unanticipated problem in the example timeline of the NIH/FDA template used by Anthropic's clinical-trial-protocol skill. The writer fills in two limits according to policy, one for unanticipated problems that are serious adverse events and one for all the rest. Both clocks start when the investigator becomes aware of the event or problem. This example text sits in Section 8.4.2, "Unanticipated Problem Reporting".